**Q: I assumed that once I give Anthropic's Small Business plugin my website during setup, it just restyles my reports to match my site. Is that how it works?**

Not quite, because it asks first. The plugin's shared artifact style guide (`small-business/shared/artifact-style.md`) covers what happens when `smb-onboard`, the onboarding skill, reads a business's website. The skill should pull the dominant background and accent colors, along with any font-family that the site declares. It should then show the owner what it found and apply those values only if the owner says yes. The guide's sample wording for that check is: "Your site uses a deep green and a slab serif — want your reports to match?" Without a yes, the extracted colors and font are not applied.